**Q: I've shipped plenty of C++ on Windows, and I'm now debugging event flow in a custom Zoom meeting UI. My understanding is that the Zoom plugin's Windows skill wants me to start with its architecture document. Correct?**

Yes. The `zoom-meeting-sdk-windows` skill, from the partner-built Zoom plugin in Anthropic's knowledge-work-plugins repository, recommends reading its SDK Architecture Pattern document first when you are debugging custom UI or event flow issues. The file is `concepts/sdk-architecture-pattern.md`, and the skill calls it "the fastest way to understand how the Windows Meeting SDK fits together."

According to the skill, every feature of the Zoom Windows Meeting SDK follows the same 3-step pattern, controllers are singletons, and event listeners use the observer pattern.